**What is "terminal host process died" in a Claude Code background session?**

*I'm new to background sessions. I opened one and saw "terminal host process died". I don't know what to press or whether I can get it going again.*

The error means that the terminal host process for that background session has died. Claude Code words it in two ways:

```
terminal host process died — press Enter to restart
This session's terminal host process died
```

Both forms describe the same failure, and both belong to Claude Code's background session errors. The first form also carries the recovery step: press Enter to restart. If your screen shows `terminal host process died — press Enter to restart`, pressing the Enter key is the action that it asks for.